# Forum thread: "My log shows a coroutine where the message should be"

**Question.** I upgraded the `anthropic` Python SDK from 0.x to 1.x. This code on `AsyncAnthropic` used to log a message and now logs a coroutine object. Can I put `await` on every response access inside my `async def` functions?

```python
raw = await client.messages.with_raw_response.create(...)
log(raw.request_id, raw.parse())
```

**Accepted answer.** Your `raw` is now an `AsyncAPIResponse`, whose `parse()`, `json()`, `text()` and `read()` are coroutines. The fix for your snippet is small:

```python
raw = await client.messages.with_raw_response.create(...)
log(raw.request_id, await raw.parse())
```

If you have `raw.text` or `raw.content` elsewhere, they become `await raw.text()` and `await raw.read()`. The blanket approach would go wrong in four ways, though.

First, `raw.request_id` is a plain attribute. So are `.headers`, `.status_code`, `.url`, `.retries_taken`, `.http_response` and `.elapsed`. Write `raw.headers["request-id"]` bare.

Second, `async def` does not prove the client is async. Look at what the accessor hangs off: `AsyncAnthropic` or one of the other `Async*` platform clients means await. An `await` on the `.with_raw_response...(...)` call, as in your first line, is equally good evidence.

Third, a line that is already awaited must not get a second `await`.

Fourth, plenty of unrelated objects have a `.parse()` or `.text`. Edit a line only when its value demonstrably originates in a `.with_raw_response.` call, tracing it across variables, return values and fixtures.

**Follow-up from the asker.** I also annotate that variable with `anthropic._legacy_response.LegacyAPIResponse`.

**Reply.** Replace both the import and the annotation with `anthropic.AsyncAPIResponse`. Values from a sync client use `anthropic.APIResponse`.